Players in a fantasy-sports app can upgrade to a paid plan in the middle of a chat, which should unlock a trade-simulation tool right away. Pushing the new definition onto the tool list makes the request fail the Claude API's prefix check, which tests that everything before a replayed `thinking` block is unchanged.

A late tool needs two moves. First, append its definition to `tools` with `defer_loading: true`; a deferred tool is safe to append while nothing references it. Second, announce it with a `tool_addition` block inside a `role: "system"` message appended to the conversation. A regular tool, one without that setting, must never be appended after the first request, because that is the `tool_set_changed` break. The model must accept mid-conversation system messages: Claude Sonnet 5, for example, accepts neither those nor `tool_addition`.